A researcher writing a lab data assistant in Python runs a local server that exposes instrument readings over the Model Context Protocol (MCP). She wants ready-made code that turns the server's tools into something Claude can call, and so far she has installed only the plain `anthropic` package.

The Anthropic Python SDK has client-side MCP helpers, functions that convert MCP tools, prompt messages and resources into Claude API types. They are included in the SDK's `mcp` extra, so she installs the package with that extra:

```bash
pip install "anthropic[mcp]"
```

Before running the command she checks her interpreter, because the `mcp` extra requires Python 3.10 or later. Once it is installed, she can import helpers such as `async_mcp_tool` from `anthropic.lib.tools.mcp` and use them with her own MCP client connection.